**Q: New to this. If a small model skips a fact because the contract words it oddly, can a later step in the Claude for Healthcare contracts skill catch it?**

The skill's README says that no downstream pass can recover what was never extracted. It calls the ability in question paraphrase recall: finding a fact when the vocabulary is disguised, such as "carrying charge" in place of "late fee". Its conclusion is that paraphrase recall is a matter of model capability, since small models read past disguised vocabulary. In its measurements, haiku scored 72% on this test while opus scored 100%, and the README describes haiku's recall misses as invisible to the rescue pass.